A dashboard for Claude Managed Agents (beta) can't read from the API which phase a workflow run's thread belongs to, since no event or field links the two. It can show how far the run, one execution of an agent-written workflow, has come by following the phase events. Keying the thread rows on `agent_name` would merge threads that share a name within the run. The key to use is `session_thread_id`, written `sessionThreadId` in the Java SDK, `sessionThreadID` in the PHP SDK, and `SessionThreadID` in the C# and Go SDKs.